# Design note: admin settings that Claude Tag users feel in Slack

This note is for whoever manages an organization's Claude account at claude.ai. For Claude Tag (Claude in Slack), that person is the admin users should contact about the settings below, and it isn't necessarily the Slack administrator.

**Spend limits have two scopes.** An admin can set a Claude Tag spend limit for the whole organization or for a channel. When usage hits either one, Claude posts "You've reached a Claude Tag spend limit." in the thread. Because the text is the same in both cases, a forwarded message won't reveal which limit was reached. Limits are raised at `claude.ai/admin-settings/usage/claude-tag`.

**The early warnings do name the scope.** Before a limit is reached, Claude can post a heads-up, with *N* as the percentage used:

- Organization limit: "Heads up — your organization has used *N*% of its monthly Claude Tag spend limit."
- Channel limit: "Heads up — this channel has used *N*% of its monthly Claude Tag spend limit."

A user who passes along one of these openings tells the admin which limit is being approached.

**Turning off Claude Opus 5 affects personal connectors.** On the Enterprise plan, admins can switch a model off for the entire organization. Personal connectors are the ones on a user's own claude.ai account, which Claude can use for that user's channel tasks once allowed. With Claude Opus 5 off, Claude declines tasks that need them and tells the user that the organization has turned off Claude Opus 5. Other work in the channel carries on.